**Briefing: parallel slide building in Claude for PowerPoint**

*The change.* An entry in Anthropic's Claude changelog, titled "Claude for PowerPoint now builds slides in parallel," announces a change in how the product produces presentations. "In parallel" means that several slides are built at once. The stated result is speed: a person who asks for a full deck gets it back sooner.

*Design behavior.* The same announcement describes three further things that Claude does inside PowerPoint. When slides are being added to an existing deck or template, Claude follows the look and the conventions of that file. It starts from the user's own templates. And it picks a chart that fits the user's data.

*Availability.* Claude for PowerPoint is generally available, and four plans include it: Pro, Max, Team, and Enterprise. It runs on the web, on Windows, and on Mac. One condition applies on all three platforms, which is that the version of PowerPoint has to be a supported one.

*Summary of the announcement:*

- Speed: several slides built at once, for faster decks.
- Consistency: the look and conventions of the deck or template being added to are followed.
- Starting point: the user's templates.
- Charts: chosen to fit the data.
- Access: Pro, Max, Team, and Enterprise, on the web, Windows, and Mac, in supported PowerPoint versions.